**Planning ahead: our current key spans subsidiaries**

*Asked:* Experienced admin here. Our existing Admin API key works across every organization under our parent organization. I intend to recreate it in claude.ai with identical scopes. Equivalent?

*Answered:* It isn't. A key created in claude.ai is for your organization only, whatever its scopes. A replacement that works across organizations is created on the API keys page of admin.claude.com (https://admin.claude.com/api-keys), under **Identity and access**. That requires a parent organization that is enrolled in Centralized Management and includes a Claude Enterprise organization. Compliance API scopes need a parent organization owner; a key with group scopes only can come from an owner or admin. If your parent organization doesn't meet those conditions, create a key in each organization. Your existing cross-organization key keeps its access, so delete it only after the new setup's calls succeed.